**Q: Once a Claude Managed Agents workflow run finishes, the session transcript disappears on its own, right? I figured that made it ZDR.**

No, finishing a run doesn't clear the transcript. Sessions in Claude Managed Agents (beta) are stateful resources, and their transcripts persist until you delete them. Workflow runs, which are executions of multi-agent programs written by an agent, are not eligible for zero data retention (ZDR). One exception exists, for self-hosted Managed Agents under Legacy ZDR. Outside that case, treat workflow runs as not ZDR-eligible, and delete a session's transcript yourself when you want it gone.